Session budgets give Claude Managed Agents an optional, hard limit on what one session may spend. A session is a stateful interaction with an agent, and its budget is chosen at the moment the session is created. From then on the platform keeps pricing everything the session consumes at public list rates, producing a running total known as the session's list cost. Once the list cost reaches the cap, the platform issues no new model requests for that session.